"Integration Issues" in the Debugging Guide of anthropics/riv2025-long-horizon-coding-agent-demo, an archived AWS re:Invent 2025 demo, covers two failures between frontend and backend. If the frontend can't reach the backend, the coding agent checks the CORS configuration, verifies the frontend and backend ports, tests the endpoint with curl first, and checks the Network tab for the exact error. If data is not displaying, the agent logs the API response in the frontend, checks that the data structure matches expectations, and verifies that async operations complete.